**Decision guide: `strictKnownMarketplaces`, `extraKnownMarketplaces`, or both**

Claude Code has two settings keys with similar names and separate jobs for plugin marketplaces.

**Choose `strictKnownMarketplaces` to enforce organizational policy.** It blocks marketplace additions that are not on its allowlist. It belongs in managed settings only, has the highest precedence and cannot be overridden. Claude Code enforces it before network and filesystem operations. When this key is set alone, users can still add an allowed marketplace with `/plugin marketplace add`. Claude Code automatically registers only the official Anthropic marketplace, and only if the allowlist permits it.

**Choose `extraKnownMarketplaces` for team convenience.** It registers marketplaces that are missing. Any settings file can hold it, and higher-precedence settings can override it. Its timing depends on the file: from user or managed settings it applies immediately, and from a repository's settings files it applies after the workspace trust dialog.

**Choose both to restrict and pre-register a marketplace for every user.** Put the two keys in `managed-settings.json`:

```json
{
  "strictKnownMarketplaces": [
    { "source": "github", "repo": "acme-corp/plugins" }
  ],
  "extraKnownMarketplaces": {
    "acme-tools": {
      "source": { "source": "github", "repo": "acme-corp/plugins" }
    }
  }
}
```

The formats differ. The allowlist is an array of direct source objects. The registration key maps a marketplace name, `acme-tools` here, to an object with a nested `source` object.